Beta callers of Anthropic's SDK libraries who referred to certain error types by a Beta-prefixed name inside the beta namespace had to look outside it after plugins gained non-beta support on 2026-12-14, in the release numbered 2.20.0 for the `ant` CLI. Nested per-use plugin types were replaced at the same time by shared types with their own names. Six errors were affected, each in both its error and details types: `scan_pending`, `scan_failed`, `plugin_name_taken`, `skill_name_taken`, `registration_pending` and `unsupported_charset`.